**Covering the time before an organization's HIPAA answer in Claude Code**

A Claude Code session can be running before its organization's answer on HIPAA status has arrived. During that interval, Claude Code relies on what the machine has recorded: if the same login is on record as under HIPAA, the session treats the status as known. Removal then depends on one event, namely an answer for that very login arriving with no HIPAA mark. The plugin seated and kept this way is the `hipaa-default` mod, which holds mods and settings hooks to administrator blocks and denies.